**Q: I'm new to this and have my Archil account ready. In what order do I run things to get the EDGAR analyst demo going?**

From `managed-agents/self-hosted-sandboxes/archil` in anthropics/claude-quickstarts, the by-hand setup is:

```sh
pip install -r requirements.txt
ant apply .
cp .env.example .env
# fill in .env
set -a; . ./.env; set +a
python seed.py
./start.sh
```

`ant apply .` creates the self-hosted environment and the agent. In `.env`, fill in `ANTHROPIC_ENVIRONMENT_KEY` (from Console -> Environments -> Keys), `ARCHIL_API_KEY`, `ARCHIL_REGION`, `ARCHIL_DISK`, `ARCHIL_MOUNT_TOKEN` and `SEC_USER_AGENT`. The `set -a` line loads those variables, `seed.py` loads the EDGAR data sets onto the disk, and `start.sh` polls the environment.

If you prefer guided setup, run this from the same directory instead:

```sh
claude "help me set up and run this Archil EDGAR demo"
```